**Passing the AWS session token when listing workspace rate limits**

An AWS session token does not go in curl's `--user` option, which holds only the access key ID and the secret access key for SigV4 signing. In the Claude Platform on AWS example for the Claude API's beta List Workspace Rate Limits endpoint, the token travels separately as an HTTP header, taking its value from the `AWS_SESSION_TOKEN` environment variable:

```bash
-H "x-amz-security-token: $AWS_SESSION_TOKEN"
```

The name of that header is `x-amz-security-token`, and the example sends it in addition to the two keys.